**Can `/buyer-list` take a sector instead of a company name? And I believe it asks me for details if I leave it blank?**

Both points are correct. The `/buyer-list` command, in the Investment Banking plugin of Anthropic's GitHub repository anthropics/financial-services, builds a universe of potential strategic and financial acquirers, and it accepts either a company or a sector as its argument. The argument hint in the command file shows this:

```
argument-hint: "[company or sector]"
```

When a company or sector is provided, the command tells Claude to use it. When the command is run with nothing supplied, the instruction is different: Claude is told to ask the user for the target company details.